**Experienced with evals, new to latency work: my Claude API result held quality in the final re-run but broke the limit we set on our second wait. Does the whole search start over?**

No. A measured latency search treats that miss the same way as failing the quality bar in the final re-run: another candidate takes the result's place. Use the next configuration in the result's tied set, or the next eligible configuration. Eligible means it clears the quality bar, holds any limit on the second wait, and sits within the cost limit per task.

The replacement doesn't get reported on its earlier numbers. Re-run it, just as you re-ran the configuration that failed.